`url_not_allowed` appears on every single lookup made by the trail-conditions helper in a hiking planner. The developer confirms that the helper has its web tools and that the park websites it requests are on its own approved list.

The list to inspect is the coordinator's. In a Claude Managed Agents multiagent session (beta header `managed-agents-2026-04-01`), a roster agent's `web_search` and `web_fetch` calls are bound by its own `allowed_domains`, by those of every agent that called it, and by the coordinator's current list. These allow-lists intersect. Here the coordinator allows only weather sites and the helper allows only park sites. The lists are disjoint, so the tool remains present but every call fails.

The repair is to add the park domains to the coordinator's `allowed_domains`, keeping the helper's list inside it. The `blocked_domains` lists also deserve a look, because they are unioned and a block at any level applies to the helper.